Mapping libraries and terrain tools are baked into the sandbox image that a drone-survey business built for its agents. Now the business wants those agents to call an imagery service without the real key inside the sandbox, and the engineer asks whether the home-built image needs any change.

It needs one. On self-hosted Claude Managed Agents, keeping the key out of the sandbox is the job of an environment variable credential: the sandbox holds a placeholder, and the egress gateway puts the true value into requests to the credential's listed hosts. The gateway is `cma-egress`, a proxy that comes in the release archive and is off by default.

With the gateway in use, a sandbox image that you built yourself has to start the worker through `cma-with-egress`. The engineer should update the image's worker launch accordingly as part of turning the gateway on.